**Turnaround time on Claude message batches? Need a number for my scheduler's timeout.**

Use 24 hours as the upper bound. That is the maximum processing time for a batch in the Claude Message Batches API, the asynchronous endpoint at `POST /v1/messages/batches`. The typical wait is much shorter: most batches complete within 1 hour. Treat the 1-hour figure as the common case and not as a guarantee, because a timeout set at one hour would give up on the batches that take longer. A better design polls the batch's status and moves on as soon as it ends. In the Go SDK, that means calling `client.Messages.Batches.Get` until `ProcessingStatus` equals `anthropic.MessageBatchProcessingStatusEnded`.